`StartVirtualMic()` is the registration function in the "Send Raw Audio" example for the Windows Video SDK, part of the Zoom plugin in anthropics/knowledge-work-plugins. It works in four steps: fetch the audio helper and return if it is null, construct a `VirtualMic` (the example's implementation of `IZoomVideoSDKVirtualAudioMic`), hand it to `setExternalAudioSource()`, and call `startAudio()`.

```cpp
void StartVirtualMic() {
    IZoomVideoSDKAudioHelper* audioHelper = sdk->getAudioHelper();
    if (!audioHelper) return;

    VirtualMic* virtualMic = new VirtualMic();

    ZoomVideoSDKErrors err = audioHelper->setExternalAudioSource(virtualMic);
    if (err != ZoomVideoSDKErrors_Success) {
        std::cout << "setExternalAudioSource failed: " << err << std::endl;
        return;
    }

    audioHelper->startAudio();
}
```